The `use rmcp::{...}` block at the top of `src/main.rs` pulls in what the Rust weather server needs from `rmcp`, the Model Context Protocol (MCP) SDK for Rust. It groups the top-level items, the `handler::server` helpers, the `model` types, `schemars` and the stdio transport in one statement. The MCP tutorial pairs it with `rmcp` version `3.4`.

```rust
use rmcp::{
    ErrorData, ServerHandler, ServiceExt,
    handler::server::{router::tool::ToolRouter, tool::schema_for_output, wrapper::Parameters},
    model::*,
    schemars::{self, JsonSchema},
    tool, tool_handler, tool_router,
    transport::stdio,
};
```